**Three company-focused prompts for the Investment Banking plugin, compared**

Three example uses in the listing for the Investment Banking plugin for Claude center on a single company: CIM Builder, Strip Profile, and Buyer List. They differ in what they produce and in how the sample prompt identifies the company.

| Use | What it produces | Company in the example |
|---|---|---|
| CIM Builder | A draft Confidential Information Memorandum (CIM) | A mid-market healthcare company |
| Strip Profile | A strip profile, one page in the example | "Target Corp", a placeholder name |
| Buyer List | A universe of strategic and financial buyers | A B2B SaaS company |

The prompts themselves are short. For CIM Builder the listing gives "Draft a Confidential Information Memorandum for a mid-market healthcare company". Strip Profile is shown with "Generate a one-page strip profile for Target Corp for our pitch book". The Buyer List example is "Build a universe of strategic and financial buyers for a B2B SaaS company".

Only the Strip Profile prompt refers to its company by a name, and it alone sets a length (one page) and says where the result is going (a pitch book). The CIM Builder and Buyer List prompts describe a type of company instead. Buyer List also stands apart in its subject, since its output consists of other parties, the strategic and financial buyers, for the company described.